An immunology postdoc is skilled at cell culture and sample prep but has never taken a computational course. His sequencing data has come back, and he doubts that an analysis tool would be written for someone like him. The nextflow-development skill in Anthropic's Bio-Research plugin, from the knowledge-work-plugins GitHub repository, names people in his position as its target users: bench scientists and researchers without specialized bioinformatics training who need to run large-scale omics analyses.

The skill lists three kinds of analysis for this audience: differential expression, variant calling and chromatin accessibility analysis. It carries them out with nf-core pipelines, namely rnaseq for RNA-seq data, sarek for WGS/WES data and atacseq for ATAC-seq data. Its checklist includes an environment check and a small test run that must both pass, and Claude is told to confirm the pipeline and genome with the user.